Several translation jobs at a subtitling company are still in progress on an agent setup that the team has decided to retire. The developer wants to freeze that setup today without cutting off the work already under way.

Archiving does this in Claude Managed Agents. An environment is the configuration that a session names through `environmentID` when it is created. Once archived, the environment becomes read-only, and existing sessions continue. The Claude PHP SDK call is under the beta namespace and takes the environment's ID:

```php
$client->beta->environments->archive($environment->id);
```

Deletion would not fit this case: `$client->beta->environments->delete()` works only if no sessions reference the environment, and the subtitling sessions still do. Archiving lets those jobs carry on while the environment itself is locked against changes.